To have future agents reviewed for risky behavior from the start, without remembering to add each one, choose the all-agents option on your self-hosted Claude Managed Agents server. Selecting particular agents is possible as well, but covering every agent is the recommended practice since later ones are included automatically. The feature being configured here is risk detection, which not every server is able to run.